**Q: I'm new to this and building an agent that analyzes company earnings. Is Claude's web search any use for regulatory filings?**

It is useful for SEC filings in particular. Since May 18, 2026, the Claude web search tool has returned richer SEC filing data, which makes it easier to ground an agent's work in primary sources with citations.

Earnings analysis, your use case, is one of the workloads that benefits. Financial research agents and due-diligence workflows gain from the same improvement, so the web search tool is a fitting choice if your project grows in either of those directions.